An investment committee member flips through a stack of dense one-page company summaries and wants to spot, without reading every cell, where a business has turned a corner. The formatting notes of the equity research tear sheet in the S&P Global plugin, part of Anthropic's `anthropics/financial-services` repository, provide a cue: bold any metric that shows a notable inflection, meaning a marked change in direction.

The skill names growth turning positive and margin expansion or compression as examples. In practice, if Revenue Growth % in the Financial Summary moves from negative to positive, that metric is bolded. The same applies when Gross Margin % or EBITDA Margin % widens or narrows notably. The rule covers deterioration as well as improvement, since compression is listed alongside expansion.